# The life of an admin API key in the Compliance API activity feed

The Compliance API endpoint `GET /v1/compliance/activities` returns a paginated list of activities for the authenticated tenant, which is the caller's parent organization or, for an organization with no parent, the organization itself. Three activity types describe what happens to admin API keys. Each one identifies its key through the string field `admin_api_key_id`, which holds the key's tagged ID.

**Creation.** An `admin_api_key_created` activity marks the moment a key was created. Besides the key's ID, it can carry `scopes`, an optional array of strings naming the scopes granted to the key. Legacy admin keys that are not scoped produce an empty array.

**Change.** An `admin_api_key_updated` activity appears when a key is renamed, activated or deactivated. The optional `updates` array breaks the update into field-level changes. Every entry has three parts:

- `type` says which field changed: `"name"`, `"status"` or `"unspecified"`.
- `previous_value` is the field's value immediately before the change.
- `current_value` is the field's value immediately after it.

Both values are strings. An entry for a rename looks like this, with illustrative names:

```json
{
  "type": "name",
  "previous_value": "reporting",
  "current_value": "reporting-2"
}
```

**Deletion.** An `admin_api_key_deleted` activity records that a key was deleted, and here `admin_api_key_id` is the tagged ID of the deleted key.

Deactivation and deletion therefore land in different types. Deactivating a key is an update and shows up under `admin_api_key_updated`, while deleting it produces `admin_api_key_deleted`. Grouping all three types by `admin_api_key_id` and sorting by the optional `created_at` timestamp, where present, gives a timeline for each key.